A coding bootcamp instructor sees her beginners produce working apps with an assistant writing most of the lines, and she wonders who will catch the flaws they cannot yet spot. Semgrep co-founder Drew Dennison raised the same concern in Anthropic's case study on his cybersecurity company, which envisions a future where AI both creates and secures software. "As software development becomes more accessible, less experienced engineers will generate more AI-written code. How do we keep that code secure?" he asked. His answer had two parts: "We need security tools embedded directly in the AI's generation process, plus verification systems to audit code in the chain of thought." The first statement is Dennison's prediction, and the second is his argument about what is needed.